**Is calling `task.cancel()` enough before exiting?**

*On redeploy, my Python webhook-triggered worker for Claude Managed Agents (self-hosted, beta) cancels its tasks and exits right away. Anything wrong with that?*

You also have to wait for them. After cancellation, a running work item still needs time to upload memory files that changed and to remove its store directories. Anthropic's sample tracks running tasks in a set named `inflight`, cancels each one, and then gathers them:

```python
inflight: set[asyncio.Task[None]] = set()


async def shutdown() -> None:
    for task in inflight:
        task.cancel()
    await asyncio.gather(*inflight, return_exceptions=True)
```

The `gather` line holds the process open until the canceled tasks end. Await `shutdown()` from your host's shutdown hook, such as an ASGI lifespan shutdown.